**"Call to undefined method" on `MessageParam::fromArray()` in PHP**

*New to this codebase, and I was asked to upgrade its Claude SDK. `MessageParam::fromArray()` now fails with "Call to undefined method". Was it removed entirely?*

It moved to the classes for each role. The PHP SDK for Claude API version `2026-10-21` splits messages into `UserMessageParam`, `AssistantMessageParam`, and `SystemMessageParam`. Two older patterns throw "Call to undefined method" as a result: `MessageParam::fromArray()` and `(new MessageParam())->withContent()`. Call those methods on the class for the role you want, so a user message goes through `UserMessageParam`. That class fills in `role` itself, which means you don't have to set it.